**Accessing Claude with the API (course module)**

"Accessing Claude with the API" is the opening module of "Building with the Claude API", a Claude Academy course. It has eight lessons: Accessing the API, Getting an API key, Making a request, Multi-Turn conversations, System prompts, Temperature, Response streaming, and Structured data. After the eighth lesson, the module finishes with the "Quiz on accessing Claude with the API".